An engineering manager had capped a test workspace's usage and now notices the cap is gone. He'd like to learn which limit disappeared and who took it away.

Deletions have their own activity type in the Claude Compliance API: `platform_workspace_rate_limit_deleted`. He narrows the feed to it:

```
GET /v1/compliance/activities?activity_types[]=platform_workspace_rate_limit_deleted
```

A matching record tells him that a workspace rate limit was deleted. Its `limiter_type` gives the type of rate limiter, `model_group` names the model group the limit applied to, and `workspace_id` points to the workspace. The `actor` field identifies who performed the deletion.

The deletion activity lists no numeric value field. To look for the number that had been set, he can check earlier `platform_workspace_rate_limit_updated` activities for the same workspace, model group and limiter type, which include `value`.